**Can Claude Code catch its own security mistakes before I open a PR?**

*My reviewers keep finding the same kinds of vulnerabilities in code that Claude wrote for me. Is there a way to have it check itself as it goes?*

Install the security-guidance plugin for Claude Code. It has Claude review its own code changes for common vulnerabilities while it works, and Claude fixes what turns up within that same session. Typical catches include injection, unsafe deserialization, and unsafe DOM APIs. Because this happens before the code reaches a pull request, less security review is left for the humans downstream. You don't have to trigger anything by hand, since the plugin runs automatically once it is installed.